**Q: Our bootstrap server sends `inferenceVertexCredentialsFile` to Claude Desktop on 3P, and I assumed anything the server delivers takes effect silently. Why does a user have to approve it?**

That key, the path to a service-account JSON file for Google Cloud's Agent Platform, is marked consent-required. A value that arrives from a bootstrap server applies only after the user approves it. The exception is when machine-scoped device management set the bootstrap server's address. The `trustBootstrapDelivery` key overrides this default behavior.

The approval step concerns bootstrap delivery only. If you set `inferenceVertexCredentialsFile` in an MDM profile, in the local configuration file or in the Enterprise Admin Console, Claude Desktop needs no approval from the user.